**Our services are in Go and Java on `bedrock-runtime`. Is user profile support limited to the `bedrock-mantle` client?**

It isn't. The latest SDK client for Claude on Amazon Bedrock (`bedrock-runtime`) takes the user profile ID the same way as the `bedrock-mantle` client, which puts it in the body's top-level `user_profile_id` field. The client is `AnthropicBedrock`, with these equivalents:

* C#: `AnthropicBedrockClient`
* Go: `bedrock.WithLoadDefaultConfig()`
* Java: `BedrockBackend`
* PHP: `Bedrock\Client`
* Ruby: `Anthropic::BedrockClient`
* Rust: `bedrock::Client`

Version matters in both directions. An earlier version leaves the request unattributed to your end customer unless you add the ID yourself. Some models need an earlier SDK version, however, so check your models before upgrading.